**Does the order of things inside `narrative.md` matter in a Claude eval hill-climb, or can I lay it out however I like?**

It matters. In the `/claude-api hillclimb` loop, where you change a Claude app, rerun a fixed eval and repeat, `narrative.md` has two parts in a set sequence. The current status table, with one row per round, sits at the top. Under it goes a single short paragraph, written by the model, that says which variant is winning and why.

Once each round has been scored, the whole file is overwritten. Think of it as a snapshot of the story to date. It is not an append-only log, so the earlier paragraph is replaced and not kept above or below the new one.